Picture three pieces of text produced by a Claude Fable 5 agent during a long asynchronous run: a finished code snippet, an update reporting how many files have been migrated so far, and a passage in which the model reasons about its next step. The snippet is a deliverable and the update holds specific numbers, so both deserve verbatim delivery, as would an answer to a question asked mid-loop. The reasoning does not, and neither does narration, since sending non-user-facing content undermines the channel. That channel is the `send_to_user` tool, which shows its input to the user mid-task.